**Questions and answers: blank plugin names in an admin dashboard**

*Our dashboard calls `GET /v1/organizations/plugins` and suddenly every row has no name or description. Did someone wipe the metadata?*

Not necessarily. If your Claude Enterprise organization uses a customer-managed encryption key, check whether that key is currently unavailable. The Plugins API normally keeps answering reads and lists in that state, but it returns the encrypted fields as `null`.

*Which data does the key protect?*

It encrypts a plugin version's files and five of the version's fields: `display_name`, `description`, `manifest_version`, `release_notes`, and `components`.

*Is the rest of the response trustworthy?*

Fields outside those five are returned as usual, so the dashboard can keep showing them. The word "normally" matters, because a read or list can also come back as `503` while the key is out.

*Only some of our plugins ever had release notes. Can we tell which ones from the response?*

Not while the key is unavailable. The `null` values can show up on every plugin and every version in the response. A version that declared `release_notes` and a version that declared none can look the same, so label the cell as unknown instead of empty.

*What brings the values back?*

Restoring the key. That clears the `null` fields, along with the other effects of the outage, such as the `400` errors `cmek_key_disabled` and `cmek_key_network_blocked` on uploads and archive downloads.

*Does this apply to Claude Console organizations?*

No. The Plugins API is available only to Claude Enterprise organizations. Claude Platform (Claude Console) organizations and organizations with HIPAA readiness enabled cannot use it.